`Upload::from_path()` and `Upload::from_bytes()` are the two ways shown here to prepare a file upload in the Anthropic Rust SDK (in beta). The first reads a file from disk and is awaited. The second takes content already in memory plus a file name, with no `.await`. Either result accepts `content_type()`, and `client.files().upload()` sends it to the Claude API.

```rust
// From disk:
let upload = Upload::from_path("report.pdf")
    .await?
    .content_type("application/pdf");
// Or, from memory:
let upload = Upload::from_bytes("Crabs walk sideways.", "notes.txt").content_type("text/plain");

let file = client.files().upload(upload).await?;
```